**I assume the Playground in the Claude Console only exposes a few basic settings, so I'd have to write code to test the less common Messages API options. Is that right?**

No. Playground, the Claude Console tool formerly called Workbench, supports every Messages API parameter, according to Anthropic's changelog entry "Workbench is now Playground." The uncommon parameters are covered along with the common ones, so there is no need to write code just to try one out. Each run in Playground also displays the full SDK request and the API response, which lets you see exactly how the parameters you chose were sent and what came back.